**What the register shows about an 8D in progress**

A cause listed in the claude-for-manufacturing quality register is always a candidate, the top-ranked one, and is never presented as established. That one-line value is `leading_cause`. Progress on the 8D investigation appears as the last discipline drafted, in `eight_d_step`, which is null before any 8D draft exists. A date for the effectiveness check goes into `effectiveness_check_due` only once committed. With `supplier_caused`, these are the four investigation fields in Anthropic's quality register record contract, and the skill `root-cause-capa` produces all of them.